An Agent Skill deleted through the Claude Console might not show up in Google Cloud's logging on Claude Models on Google Cloud (Anthropic managed). Console actions of that kind are covered by the Activity Feed of the Compliance API, provided the organization had the Compliance API turned on at the time. Requests sent to the Skills API are audited with a different tool on this platform: Data Access logs, enabled in Cloud Audit Logs.